**Q: A colleague mentioned a Claude plugin called AI-Firstify and said it's built on some TechWolf training material. Is that right, and what is it for?**

Yes, that's right. AI-Firstify is a plugin listed in the Claude plugin marketplace on claude.com, and its listing ties it to the TechWolf AI-First Bootcamp. The listing describes it as an "AI-first project auditor and re-engineer based on the 9 design principles and 7 design patterns from the TechWolf AI-First Bootcamp". By that description, the plugin has two jobs: it audits a project, and it re-engineers a project. The basis for both is the bootcamp's material, which the listing counts as 9 design principles and 7 design patterns.